Members of a running club paste short links to race pages into a calendar assistant. The developer put the link shortener's host, `go.example.com`, on the agent's permitted list, yet most links fail to open.

Two checks are at work in Claude Managed Agents (beta header `managed-agents-2026-04-01`). If the organization has set allowed or blocked domains for web fetch on the Capabilities page of the Claude Console, a URL requested through `web_fetch` must clear the organization's list as well as the agent's per-tool lists, which are `allowed_domains` or `blocked_domains` on the agent toolset. The same test applies to any URL that a redirect leads to. When any list excludes a URL, the `web_fetch` call returns an error result to the agent.

Permitting the shortener alone is therefore not enough. A link that redirects to `races.example.org` works only if both hosts pass the organization's list and the agent's list.